An operations engineer at a travel company is writing a runbook for a session export that has now failed three nights in a row. He needs to state when to escalate and what to send.

For the Claude Compliance API's local session endpoints, which cover sessions on users' machines, any of the 503 `overloaded_error` conditions that recurs across runs is a reason to contact your Anthropic representative. The report should include the value of the `request-id` response header, so the exporter ought to log it on failure.

Customer-managed encryption keys add one check first. A "Captured content" 503 persists while such a key cannot be used, so escalate that case only if the error continues while the key is usable. To see whether a service-wide incident is under way, the runbook can point to status.anthropic.com.